A developer who updates a Claude Managed Agents agent and then compares version numbers finds that the update returned a new one, provided the update actually changed something about the agent. The earlier version was not rewritten in place. This happens because each version of the agent object is immutable, and a change is recorded as a new agent version.